Beyond building new decks, the Pitch plugin for Claude handles several related tasks, according to its Claude marketplace listing. Users can search their decks and reuse the content in them, organize their workspace, set up share links, and track engagement. Pitch is the marketplace plugin for creating, editing and sharing presentations from Claude.